**Q: I thought only Verified connectors could have Anthropic hold their OAuth client. Mine is labeled Community. Am I locked out?**

You aren't. A Claude connector listing can use Anthropic-held client credentials (`oauth_anthropic_creds`), where you create an OAuth client and enter its ID and secret in the developer portal, under either label: **Community** or **Verified**.

The limit to watch is the URL option. These credentials are tied to exact server URLs, so they can't be combined with a **URL pattern**, the option where each customer enters their own URL. They do work with a **Universal URL** and with **Multiple URLs**. Choosing Multiple URLs brings its own condition, regardless of authentication type: the listing can be published only once it has the Verified label.